**Should my Claude API error handler branch on `type` or on the error code? Not sure which is primary.**

Use the code when you recognize it, and fall back to `type` or the HTTP status otherwise. A single `error.type` can cover several causes; `error.details.error_code` names one of them. For instance, on the Messages API `enforced_spend_limit_reached` narrows a `rate_limit_error` to the monthly spend cap.

The fallback matters for two reasons: only some errors have a code, and the set of codes can grow. The full list is under `ErrorDetails` in the API reference. In this Python sketch, `body` is the parsed JSON error response, and the two handlers are yours:

```python
error = body["error"]
code = error.get("details", {}).get("error_code")
if code == "enforced_spend_limit_reached":
    handle_spend_cap()
else:
    handle_by_type(error["type"])
```